The Zoom Video SDK UI Toolkit should be loaded only on the client when a project runs into server-side rendering (SSR) or Next.js errors. The example error quoted on the Zoom plugin's UI Toolkit troubleshooting page is "window is not defined". The page, part of the partner-built Zoom plugin for Claude, says to fix this by bringing in the toolkit through a dynamic import placed in a client component.